**Planning note: preparing a Claude Tag pilot**

Claude Tag is Claude working in a team's Slack channels, for organizations on Team and Enterprise plans. Several preparations can be finished before the Owner opens the setup page.

**Confirm first that the organization is eligible.** Claude Tag can't be used by an organization that has Zero Data Retention (ZDR), customer-managed encryption (CMEK), or the HIPAA configuration for Claude Code (local mode) and Cowork (local mode). The ZDR conflict comes from storage: Claude Tag keeps channel memory and session transcripts, and ZDR doesn't allow that. A CMEK policy and the HIPAA configuration also don't allow Claude Tag.

**File the network request early.** Where any of the organization's services restrict traffic by IP, the Claude Tag network requirements request should go to the network team well ahead of the pilot. Many organizations need days to approve an IP allowlist change.

**Load credits.** Channel work consumes the organization's usage balance. A Team plan runs nothing until credits are in place, and they can be bought at `claude.ai/admin-settings/usage`.

**Pick a public channel.** The launch step, which adds Claude to channels and switches Claude Tag on, asks for at least one public Slack channel. A new channel made for the pilot works, and so does any existing public one. The same channel can be used to verify the setup.

**Schedule tool access as a later task.** Setup connects Claude to the Slack workspace and turns Claude Tag on. Claude receives access to tools like the issue tracker or data warehouse after setup, so a pilot that depends on those tools needs time reserved after launch.